A city parking-permit app loads Claude's published signing keys and crashes partway through the list. Its loader expects every entry to be an elliptic curve key, and some entries aren't.

The key set for signing in with Claude, a Beta Service, holds two kinds of key. It lives at the discovery document's `jwks_uri`, `https://identity.anthropic.com/users/jwks.json`, and contains P-256 elliptic curve keys for ES256 along with RSA keys for RS256. The loader has to tolerate both, even though an app is set to one algorithm.

Choosing the right entry needs no guesswork. Every key has a `kid` and an `alg`, and the header of each ID token (the signed JWT identifying the person) carries the `kid` and `alg` of the key that signed it. The permit app reads those two header values and selects the matching key. Keys should be fetched from `jwks_uri` rather than hardcoded.